Code Review, the pull request review feature of Claude Code, is used inside the company that makes it. In its October 15, 2026 general availability announcement, Anthropic said that it runs Code Review on pull requests at Anthropic. According to the company, this internal use shows it where reviews slow its own engineers down.